Sorting access events from Anthropic for a brewery-inventory app, a developer notices a position number on each one, sees that the earliest is 0, and assumes that having a number means the event is safely on record.

The number is `transparency_log_leaf_index`, the event's zero-based position in the organization's transparency log. This append-only signed log is a beta part of Access Transparency on Claude Platform, available to eligible customers. Order matters here: when an event becomes eligible for the Activity Feed, Anthropic first appends it to the log as a leaf (an entry) and only then serves it on the feed with its index.

The assumption is still wrong, because the index is a pointer and proves nothing. The developer should verify an inclusion proof, which shows the event is present at that position under a signed checkpoint, before treating it as committed.